**Q: I'm evaluating two prompts for my Claude API app. Can I just count characters and divide to get token counts for the cost column?**

Don't estimate. Token counts guessed from string length are off by enough to reverse a cost comparison, so the prompt that looks cheaper in your spreadsheet could be the more expensive one.

Every Claude API response carries a `usage` block, and that is where an eval (a test suite that scores your app's outputs) should get its numbers. For each row of results, record four counts from it: input tokens, output tokens, cache-read tokens and cache-write tokens. Store them at the row level when the call returns, so that the cost for each variant is built from what the API reported.